The `search` skill in Anthropic's enterprise-search plugin distinguishes keyword search from semantic search for two kinds of connected tool, chat and knowledge bases. In both, it tells Claude to use keyword search for exact matches. In chat, Claude is to use natural-language queries for semantic search when appropriate. In a knowledge base, Claude is to use semantic search for conceptual questions.